# Mock interview: platform engineer, Claude Haiku 5.5 round

**Interviewer:** You change the model ID on a Messages API service from `claude-haiku-4-5` to `claude-haiku-5-5` and touch nothing else. What could come back as a 400?

**Candidate:** I'd look for four things. One is a thinking setting of `{"type": "enabled", "budget_tokens": N}`. Another is a `messages` array whose last entry is an assistant turn. The third is a declaration of the `computer_20250124` tool. The last is the `fine-grained-tool-streaming-2025-05-14` beta header, though that one fails only when the request also carries a toolset entry.

**Interviewer:** That trailing assistant turn is a prefill, text the model is meant to continue. Suppose I send `thinking: {"type": "disabled"}`. Does it work then?

**Candidate:** No. That reasoning holds for Claude Haiku 4.5, which takes a prefill as long as thinking is off. Claude Haiku 5.5 refuses the prefill whether thinking is on or off, so the conversation has to finish on a user turn.

**Interviewer:** Our computer use agent runs on Amazon Bedrock. What can it declare?

**Candidate:** The `computer_toolset_20260801` toolset is the standard route for Claude Haiku 5.5. Bedrock offers a second one: the `computer_20251124` tool, sent together with the `computer-use-2025-11-24` beta header.

**Interviewer:** Last question. Does the move give the agent anything it lacked?

**Candidate:** It gains the browser use tool, `browser_toolset_20260801`, which is meant for tasks inside webpages. Claude Haiku 5.5 supports it and Claude Haiku 4.5 doesn't, so I'd check which of our tasks happen within a web page.